**What do I actually get back from `initializationResult()`?**

In the TypeScript Agent SDK, `initializationResult()` returns an `SDKControlInitializeResponse`, which holds the session's initialization data. Six fields are required by the type: `commands` (`SlashCommand[]`), `agents` (`AgentInfo[]`), `output_style` (a string), `available_output_styles` (a string array), `models` (`ModelInfo[]`) and `account` (`AccountInfo`). Five more are declared optional, so check for them before reading:

```typescript
type SDKControlInitializeResponse = {
  commands: SlashCommand[];
  agents: AgentInfo[];
  output_style: string;
  available_output_styles: string[];
  models: ModelInfo[];
  account: AccountInfo;
  fast_mode_state?: "off" | "cooldown" | "on";
  fast_mode_disabled_reason?: FastModeDisabledReason;
  hooks_applied?: boolean;
  sdk_mcp_manifests_parked?: Record<
    string,
    | "parked"
    | "already_connected"
    | "protocol_version_mismatch"
    | "malformed"
    | "not_honoured"
  >;
  claude_code_version?: string;
};
```